The deployment checklist in the Zoom plugin's Windows Meeting SDK guide lists the steps for shipping an app:

- Copy the SDK DLLs from `\bin` to the app directory.
- Copy the Microsoft Visual C++ (VC++) runtime DLLs that match the app's architecture.
- Handle `bin/aomhost` by architecture: remove it for x64 and ARM64, or put the runtime DLLs in both `bin` and `bin/aomhost` for x86.
- Exclude the protected files from code signing.
- Test on a clean machine without Visual Studio installed.
- Include `cptinstall.exe -uninstall` in the upgrade process.